Attaching an Access bundle, or tracing a Slack channel's Claude Tag setting back to where it comes from, became possible by API on October 23, 2026. So did reading and changing Claude Tag settings for Slack channels and Slack workspaces. The capability was a beta limited to Claude Enterprise organizations, with Claude Platform (Claude Console) organizations excluded. All of these operations sit under `/v1/organizations/claude_tag/`, the endpoints of the Claude Tag API.